A first pitch, a reply, a follow-up after a contact has gone silent, a reworked draft, or a single message addressed to several stakeholders can each be fitted to whoever will read it. Sellers using Claude get this recipient-matched writing and rewriting from the Humantic AI plugin, made by Humantic AI, Inc., through the skill called `sales-email`.